The **1M context window** entry in Claude Desktop's model picker makes a session assume a window of 1M tokens when it runs through an LLM gateway, whatever the model ID is. The single entry that results from the `prefer1m` setting or the `modelPrefer1mContext` setting has the same effect. The window is an assumption, since the session can't read the real one from the provider through a gateway.